**MCP server named `localhost:8080` suddenly returns 400**

*I named my server after its address. Claude Sonnet 5.5 had no complaint. Which names are safe on Claude Sonnet 5.6?*

The colon is the problem. With the MCP connector, Claude Sonnet 5.6 returns a 400 error for some server names that Claude Sonnet 5.5 accepts, and `localhost:8080` is rejected because it contains a colon. Short names built from ASCII letters, digits, hyphens, and underscores need no change, so something like `local_server` fits. For any name outside that pattern, test it against Claude Sonnet 5.6 and rename the server if the Claude API rejects it.